To report progress during a `tools/call`, a Model Context Protocol (MCP) server can send `notifications/progress` messages first and the JSON-RPC response last, all on one Server-Sent Events stream tied to that call. The stream ends after the response. A bare `202 Accepted` means something else: the client POSTed a JSON-RPC notification and the server took it, whereas a notification it cannot accept draws an HTTP error such as `400 Bad Request`. Both behaviors belong to the Streamable HTTP transport as of revision 2026-07-28, where the first is known as a streaming response.